**Q: My Claude Code install is set up for Bedrock. Sending to a cloud session with `--cloud <session-id>` fails with "Cloud sessions aren't available with Amazon Bedrock." How do I get it working?**

`Cloud sessions aren't available with <provider>.` appears when Claude Code is configured for a third-party provider. The provider in the message carries the label your configuration uses, which is why you see `Amazon Bedrock`; someone else might see `Google Vertex AI`.

Take out that provider's configuration, then sign in with an Anthropic account. For Bedrock, that can mean unsetting `CLAUDE_CODE_USE_BEDROCK`:

```bash
unset CLAUDE_CODE_USE_BEDROCK
claude auth login
```

After signing in, send the message again with `claude -p "your message" --cloud <session-id>`.